Claude's file creation feature, available in the Claude app, can build Excel models. Examples include financial forecasts with working formulas, budget trackers that calculate automatically, and analyses of sales data. File creation means that Claude produces the spreadsheet itself and returns it to the user for further edits, so a request for a forecast results in an Excel file with formulas that work when it is opened.